Claude's tool search tool typically cuts the tokens spent on tool definitions by over 85 percent. The saving comes from loading just the 3–5 tools needed for a given request. For scale, a typical setup spanning five servers (GitHub, Slack, Sentry, Grafana and Splunk) can consume about 55k tokens in definitions alone before any work starts. The feature is a server-side tool on Claude Platform, available on Claude 4.5 and later models.